**Q: FCF conversion and FCF margin are just two names for the same ratio in the comps-analysis skill, right?**

No, they are separate ratios. In the comps-analysis skill from Anthropic's financial-services repository, which teaches Claude to build comparable company analyses, both put free cash flow (FCF) in the numerator, but they divide it by different figures:

```excel
FCF Margin = Free Cash Flow / Revenue
FCF Conversion = FCF / Operating Cash Flow
```

FCF Margin measures free cash flow against revenue. FCF Conversion measures free cash flow against operating cash flow. A column labeled FCF Conversion that divides by revenue would actually be showing FCF Margin under the skill's definitions.